The training coordinator at a hospitality group wants instructors to write handbooks and build presentations with Claude, while front-desk staff only need to read the results. With a Claude Enterprise plan, custom roles handle the split. A custom role is a set of permissions that applies to members whose role is set to "Custom."

Two separate capabilities are involved. Docs lets members create docs with Claude Docs, and Slides lets them create slide decks with Claude Slides. An Owner opens Organization settings > Roles, turns on both in the instructors' role, and leaves them off in all the front-desk roles. Front-desk staff lose nothing as readers: members without Docs can still open docs shared with them, and members without Slides can still open decks shared with them. A role can also grant one capability without the other.